Imagine a run that gathers customer complaints, has three agents confirm each one, and writes a summary. Could the complaint list be empty when the next phase needs it? What do the agents' prompts count as "confirmed" or "passed"? Does a phase return a value, such as an error count, that nothing later uses or checks? Do the prompts keep the three judges out of one another's files, given the shared container? These are the four checks to make when reading a dynamic workflow in Claude Managed Agents (beta).